Reviewing a translation utility, Hiro keeps spotting code paths where someone opened a conversation with Claude and forgot to shut it. The utility uses the V2 session API on TypeScript Agent SDK 0.2.x, and he would like the shutdown to happen without anyone remembering it.

Declaring the session with `await using` does that. The session closes automatically when the enclosing block exits:

```typescript
import { unstable_v2_createSession } from "@anthropic-ai/claude-agent-sdk";

await using session = unstable_v2_createSession({
  model: "claude-opus-4-7"
});
// Session closes automatically when the block exits
```

This snippet sends no message, so running it prints nothing. `await using` is a TypeScript 5.2+ feature for automatic resource cleanup. On an older TypeScript version, or if compatibility issues appear, Hiro calls `session.close()` manually instead. V2 itself is unsupported and was removed in Agent SDK 0.3.142.